A platform engineer looks after many services, and dependency upgrades keep arriving. Each one is routine, and she wants them handled without anyone sitting at the keyboard.

The Claude Code team calls this a proactive loop. An event or schedule triggers it, with no human involved in real time. Stopping works on two levels: each task exits when its goal is met, while the routine itself runs until she turns it off.

The team says proactive loops are best for recurring streams of well-defined work, such as bug reports, issue triage, migrations and dependency upgrades. They are built in Claude Code by composing primitives like `/schedule` and `/goal` with features like auto mode. To manage usage, the team advises routing routines to smaller, faster models and using the most capable model for judgment calls.